Each quarter, a manager at a job-board company asks how much Claude traffic the résumé-feedback feature is allowed to send, compared with the allowance for the company as a whole. The developer answers from a hand-kept note and is never sure it is still right.

Claude Platform's Rate Limits API replaces the note. It provides report endpoints at two levels: one view of rate limits for the organization, and one for a workspace. If the résumé feature has its own workspace, the developer requests that workspace's report alongside the organization's report and has both halves of the comparison. The report endpoints accept filters, so a request can be narrowed to the part the manager cares about.

The endpoints and the available filters are described at `https://platform.claude.com/docs/en/manage-claude/rate-limits-api.md`.